`--scope managed` can't be used with `claude mcp add` or `claude mcp add-json` in Claude Code. The managed scope holds the MCP servers an organization provides through the `managedMcpServers` managed setting, and Claude Code reads those servers from managed settings only, so the commands have no way to write there. They fail with:

```text
Cannot add MCP server to scope: managed
```

To provide a server to everyone in your organization, add it to `managedMcpServers` in the managed settings you deploy.